**Q: I've built a data agent with Atlan's Analytics Agent plugin, but how do I find out whether its answers are right, and why it misses when it does?**

That is the job of the `accuracy-check` skill, one of the skills in Atlan's Analytics Agent plugin in the Claude marketplace. It tests your agent on an eval set, which is a list of questions whose answers are already known. It then scores the agent and explains each wrong answer, so you get a reason for every miss along with the score. Atlan's description says the skill is used when someone asks to test or score accuracy. Starting an accuracy check is also one of the moments when the plugin can run helper agents in your session, and Atlan says it announces that first.